Placing your own data points, dragging one across the plot, and seeing a fitted line shift in response is something you can do without leaving a chat. On Claude.ai, Claude can produce an empty scatter plot right in the conversation, ready for you to fill by clicking. This kind of visual is an interactive blank canvas, and it comes with no points loaded, so every point on it is one that you put there.